A person who has never used Claude, the AI assistant from Anthropic, may wonder whether prior experience is needed before taking a course whose examples feature it. Clear guidance for getting started accompanies every exercise in Claude Academy's "AI Fluency: Framework & Foundations" course, which is why beginners with Claude can take it.